**Design note: when Claude Code needs an MCP server**

**Context.** A team uses Claude Code as its coding assistant and wants it to work with the team's database and an internal API. The question is which needs the built-in tools already meet and which call for an extension.

**What is already there.** Claude Code offers four kinds of capability: file operations, terminal access, web access and MCP server support. The first three cover much of the team's daily work.

- Running a build or a script falls under terminal access, since Claude Code can execute commands straight from the conversation.
- Looking up a framework's documentation or pulling in a code example falls under web access, which handles these tasks and more.
- Changing the project's code falls under file operations.

None of these needs requires connecting anything extra.

**What the fourth capability adds.** MCP (Model Context Protocol) is an open standard, and an MCP server provides tools that Claude Code can use once the server is connected. This is the extension point for specialized tools. Databases and APIs are typical targets, and the same approach applies to any other service that a developer works with.

**Decision.** The team relies on the built-in terminal, web and file tools for builds, research and code changes. For purpose-built database and API tools, it connects MCP servers, which extend Claude Code beyond its original toolset.